**A live artifact that asks for approval on every tool call**

Repeated approval prompts from a live artifact, one per MCP tool call, became normal in some third-party (3P) deployments of Claude Desktop on 2026-11-24 with v7.37095.0. A tool escapes the prompt only if it is set to `allow` and its server comes from the organization, either as an organization plugin or via `managedMcpServers`. The prompts appear where `mcpPersistentAlwaysAllowEnabled` has the value `false`.